Claude Opus 5.6 is the recommended starting model for a customer support agent built on the Claude API. Picking a model for support chat involves trade-offs among cost, accuracy and response time, and Claude Opus 5.6 offers a balance of all three. The model also suits even the most complex support scenarios, the ones that require deep reasoning across long, multistep conversations.